**`default_config.permission_policy` in agent responses on Amazon Bedrock**

`default_config.permission_policy` shows which permission policy a toolset got in Claude Managed Agents on Amazon Bedrock (beta). Read it in the response that comes back when you create or update an agent. In Java and PHP the path is `defaultConfig.permissionPolicy`, and in C# and Go it is `DefaultConfig.PermissionPolicy`. The Amazon Bedrock console sets values of its own, so read back any agent you create in the console as well.